# Troubleshooting `query()` options in the TypeScript Agent SDK

These entries cover symptoms tied to `Options` fields in the Claude Agent SDK for TypeScript.

**The resume is rejected and the message mentions `--resume-drops-turn`.** You passed `resumeSessionAt` together with `resumeDropsTurn`, the prompt UUID of the turn that the truncating resume should discard. Claude Code found something in the discarded range that isn't attributable to that turn. Absorbed queued messages and task notifications are examples. The option requires Claude Code v2.1.223 or later, and only Agent SDK and print-mode resumes read the two values.

**The earlier conversation didn't come back.** Check which option received the ID. `resume` takes the ID of a session to resume. `resumeSessionAt` takes a message UUID, not a session ID. `sessionId` only replaces the auto-generated session UUID with one that you choose.

**An error about skill names appears before Claude Code starts.** From Agent SDK v0.3.221, malformed and wildcard-form entries in `skills` are rejected before the process launches. List exact names, or pass `'all'` to enable every discovered skill. The option limits the main agent's skills, and a call that also sets `tools` should have `'Skill'` in that array.

**No `prompt_suggestion` message arrives.** Confirm that `promptSuggestions` is `true`, because it defaults to `false`. Even when it is enabled, Claude Code skips the predicted next prompt on some turns, such as when your account is near or at its usage limit.

**You need to see stderr output.** Pass a `stderr` callback, which has the type `(data: string) => void` and is `undefined` by default:

```typescript
import { query } from "@anthropic-ai/claude-agent-sdk";

const result = query({
  prompt: "Analyze this code",
  options: { stderr: (data) => console.error(data) },
});
```